Priya, a backend developer, asks Claude Code to migrate several hundred files late on a Friday. Dozens of agents start working, so she quits the terminal and assumes the job will be done by Monday. It isn't.

Her migration is a dynamic workflow, a JavaScript script that Claude writes and a runtime executes to coordinate many subagents. A run in progress does not carry on by itself after you exit Claude Code or send the session to the background. It moves forward again only when Claude relaunches it with a `Workflow` call.

That relaunch replays the run from its saved results, so agents that finished usually return what they already produced instead of repeating the work. On Monday, Priya returns to the same session and asks Claude to relaunch the workflow.